# Worked Example: Three Requests Through Claude's Prompt Cache

An application calls Claude on Google Cloud's Vertex AI with prompt caching enabled. Each request sets two cache breakpoints, meaning two places where content is marked for caching: one on the tool schemas and one on the system prompt. A request is allowed to hold multiple breakpoints, and caching proceeds through tool schemas, then the system prompt, then the message history. All three requests are sent in quick succession.

**Request 1: everything is new.** Claude processes the tools and system prompt and stores the result. The response's usage field reports `cache_creation_input_tokens`.

**Request 2: nothing has changed.** The tools and system prompt match exactly, so usage reports `cache_read_input_tokens` instead.

**Request 3: same tools, different system prompt.** The outcome depends on how long the tool schemas are.

- *The tools alone reach the minimum cacheable length.* The breakpoint on the tools wrote an entry during request 1. Claude now reads the tools from the cache and writes the new system prompt to it, so this one request shows a cache read and a cache write together.
- *The tools alone fall short of the minimum.* A breakpoint writes nothing when the content up to it is under the minimum length, so the tools breakpoint never produced an entry. No partial read takes place in request 3.

The two outcomes come from identical code, and only the size of the tool definitions separates them.